After describing his ideal look for annual reports to Claude and asking it to make those standards reusable, nonprofit director Kwame wonders what he'll get back. He half expects a long prompt to copy into every chat, followed by setup work.

What Claude produces when asked to create a Skill is a complete skill structure. At its center is SKILL.md, the main instruction file, which defines when and how the Skill activates. Alongside it are supporting reference files for Claude to consult, such as a technique catalog or a library of design exemplars. The Skill is immediately usable once Kwame adds it to his Claude Skills library. Creating and using it requires code execution and file creation to be on in Settings > Capabilities > Skills.